An archived vault is missing from a default vault listing in the Anthropic Terraform provider, because the `anthropic_beta_vaults` data source leaves archived vaults out when nothing else is specified. Getting them into the `items` list takes one Boolean set to `true`. That setting is `include_archived`, which is `false` when omitted. In the example, only the second block returns archived vaults.

```hcl
data "anthropic_beta_vaults" "default" {}

data "anthropic_beta_vaults" "with_archived" {
  include_archived = true
}
```